**Decision guide: which status code to send to a Zoom webhook**

The status code that a server returns determines whether Zoom delivers an event again. According to the Zoom plugin's webhook server example (anthropics/knowledge-work-plugins repository), Zoom retries on status codes of 500 and above and on network errors such as a timeout or a refused connection. It makes no retry after 200-299 (success), 300-399 (redirects) or 400-499 (client errors). The example's `POST /webhook` code makes these choices.

**Is the event `endpoint.url_validation`?** This is Zoom's CRC (Challenge-Response Check) request. The production handler answers it first, before any signature check.

**Did signature verification fail?** Send 401 Unauthorized. That code is a client error, a range that Zoom does not retry.

**Is the event verified?** Send 200 immediately with `res.status(200).send()`, since Zoom expects a response within 3 seconds. The production server defers the work by calling `handleEvent(event, payload)` inside `setImmediate(...)`, with a `.catch` that logs errors from the handler.

**Was an error thrown in the route itself?** The `catch` block sends 500 Internal Server Error, which falls in the range that Zoom retries.

**Has the event been seen before?** Skip it and still send 200. A separate retry-handling snippet in the example recognizes repeats by building an identifier and looking it up in an in-memory `Set`:

```javascript
const processedEvents = new Set();

// inside the webhook route
const eventId = `${event}-${event_ts}-${payload.object?.id || ''}`;
```

If `payload.object` has no `id`, the last part of the identifier is an empty string.